Failing turns, actions marked `Blocked`, a card or notice mentioning a built-in safety check, or work that continues with no message: these are the four ways a missing Auto mode verdict shows up in Claude Desktop on an LLM gateway. A verdict is the model provider's decision on an action, and it goes missing when the gateway or provider falls short of the requirements for the review a session requested. From February 16, 2027, when Claude Code's built-in safety check ends for all organizations, it covers none of the four. Actions needing review that lack a verdict are then held for user approval or not run.